An animal shelter generates adoption profiles with Claude and wants them to describe each pet accurately from staff notes. The volunteer who wrote the test script gave points for cheerful adjectives, reasoning that lively profiles are probably good ones.

Optimizing against that script with `/claude-api hillclimb`, the loop of running an eval, editing the app and re-running, would chase the wrong number. The eval should measure the outcome that you want to improve. Scoring a behavior merely assumed to correlate with that outcome is a pitfall, and adjective counts can climb while accuracy stays where it was.

The shelter's eval should grade each profile against the staff notes. A stand-in behavior is accepted when the real outcome is too expensive to measure every round, on condition that it is declared up front and the winner is run once on the real eval.